Requests for chats worked in the morning and fail in the afternoon on a real-estate portal developer's machine. In between, the developer pasted a second Claude credential into the same environment variable to try out activity events, replacing the first.

Claude's Compliance API uses two key types: the Compliance Access Key (`sk-ant-api01-...`) and the Console Admin API key (`sk-ant-admin01-...`), which cannot read chats. When both are provisioned, separate variable names keep the Admin API key from overwriting the other:

```bash
export ANTHROPIC_COMPLIANCE_ACCESS_KEY=sk-ant-api01-...
export ANTHROPIC_ADMIN_KEY=sk-ant-admin01-...
```

The Compliance API cURL examples read `$ANTHROPIC_COMPLIANCE_ACCESS_KEY`. To call the Activity Feed with the Admin API key, edit the command and put `$ANTHROPIC_ADMIN_KEY` in its place. That call works only if the Admin API key was created while the Compliance API was on for the Claude Console organization.